`claude mcp add --web` is the Claude Code command that adds a remote Model Context Protocol (MCP) server to your claude.ai account as a connector. When it prints one of its messages, the normal result is that the command stops there. A few messages are exceptions, and the command carries on after printing them. Four examples are `Claude Code couldn't check the claude.ai connector directory`, `Your claude.ai account already has a connector`, `MCP server has the same address`, and `Claude Code can't tell yet whether`. Each quoted string is only part of the full message.